Each major product gets 8-12 points and each major region gets 6-8 points when Claude explains what lies behind a company's forecasts in the final research report. Assumptions on margins, operating expenses, capital expenditure and working capital are included as well, all specific and quantified, for 2,000-3,000 words in total. The Scenarios and Revenue Model tabs of the Excel financial model supply the inputs. In Anthropic's financial-services repository, the initiating-coverage skill's Task 5 (Report Assembly) heads this writing Projection Assumptions and flags it as critical.